**Querying and analyzing NetSuite data with Claude**

Someone who wants Claude to query NetSuite data and analyze it for insights can find that connection in the Claude marketplace. The listing is titled NetSuite and sits at claude.com/marketplace/plugins/oracle-netsuite. According to its description, the link between Claude and NetSuite is flexible and scalable, and its purpose is to let AI query and analyze the data held in NetSuite.